Whenever the model behind his product changes, a machine learning engineer has to tell his colleagues whether results improved and what the change did to spending and speed. He wants an example of a team that measured these things together and quickly.

One example appears in the description of "Evals for taste: Hill-climbing a slide-generation agent", a session of Code w/ Claude 2026. According to that description, an eval (evaluation) system was built from real user projects. It was rubric-driven, meaning that a set of scoring criteria guided it, and it was replayable, meaning that it could be run again. The description says that the system gave five kinds of signal: quality, cost, latency, error and token signals. It delivered them in under 6 hours per model change, a figure that the engineer can cite as the session description's own claim.